Four known situations end in the same status code when a Claude Enterprise system asks for a claude.ai project's cost labels or tries to change them. The project may be deleted. It may be owned by a different organization. It may be protected with trusted devices. Or claude.ai may have created it for one of its own features. Each of these produces `404`, and they are examples rather than the complete set of causes. The requests involved are those of the project tag endpoints, a beta part of the Admin API open to eligible Claude Enterprise organizations.